**Tweaking wording with no way to tell if it helped**

Dele writes product descriptions with Claude and has reworded his instructions a dozen times, judging each result by feel. What he lacks is the groundwork for prompt engineering, the practice of refining a prompt to get better output. A reference answer in the evaluation set of the July 2024 Claude Cookbook guide "Retrieval augmented generation" records what Anthropic recommends having in place before starting:

1. A clear definition of success criteria.
2. Ways to empirically test against those criteria.
3. A first draft prompt to improve.

Dele already has the third item. He still needs to write down what a good description is and set up a test he can repeat after each edit. Broader implementation work, such as scoping use cases, designing integrations and preparing data, is a different list: the guide's judge, Claude 3.5 Sonnet, failed an answer that substituted it.